# Risk register for Claude Tag settings updates

Some updates sent through the Claude Tag API affect people who are working with Claude in Slack at that moment. The API is a beta (header `experimental-claude-tag-2026-10-21`) limited to Claude Enterprise organizations. The term *guest policy* below means the setting that determines what Claude does while a Slack guest is present.

**Risk 1: sessions end in one channel.** A new guest policy on a single channel can end Claude's running sessions in that channel.

**Risk 2: sessions end across a workspace.** The same kind of change on a workspace can end running sessions in the channels that inherit the policy. This Python SDK request is an example. The policy is an object with a `type`, and `restrict` stops Claude from answering while a guest is in a channel:

```python
import anthropic

client = anthropic.Anthropic()

workspace = client.beta.organization.claude_tag.slack_workspaces.update(
    "slws_011CZkZnWa7xPc3uJfZe5LgT",
    settings={"guest_policy": {"type": "restrict"}},
)

print(workspace.settings.guest_policy)
```

**Risk 3: Claude answers in more places.** Sending `null` (`None` in Python) makes a channel or workspace inherit that setting again. If the stored value was `false`, the clear can switch Claude on. If it was a `restrict` guest policy, Claude may start answering with a guest in the channel. To keep a value, leave the setting out of the request.

**Risk 4: a clear is refused.** Expect `400` from a request that clears a stored reply mode, which governs how Claude takes part in a channel. The same status comes back for clearing an environment that is a restricted runner pool, which only some members may use and which an organization owner picks in claude.ai.

**Risk 5: valid changes are lost along with an invalid one.** When the API rejects one setting for a channel or workspace, nothing from that request is stored.